**Q: So the launch-your-agent interview is basically a questionnaire I fill out, and it pastes my answers into a prompt?**

No. The launch-your-agent skill, from the GitHub repository anthropics/launch-your-agent, explicitly treats its founder interview as a mapping exercise and not a form. Each answer locks in one or more decisions about Claude Managed Agents primitives, the configurable building blocks such as the agent, environment, outcome and memory store. For example, what "done" looks like maps to an Outcome, and what software the task needs maps to the Environment's `packages` and runtime. The result is a build sheet, made of `build-sheet.json` plus human-readable files, and that build sheet fully determines the configuration.